**Just checking: Claude Code can keep working until a condition is met without me installing any hooks or contract files, correct?**

Correct. The built-in `/goal` command is a one-line completion checker:

```
/goal every feature in PROGRESS.md is implemented, committed, and its tests pass
```

After every turn, a separate fast model checks the condition and keeps the session going until it's met. No contract file or hooks are required. The command works the same in interactive Claude Code, in `claude -p` and in Remote Control. The anthropics/cwc-long-running-agents repository, which ships example hooks and an evaluator subagent for custom harnesses, notes that `/goal` works with or without its primitives and recommends trying both approaches to see which fits your workflow.